**I accepted the trust prompt in my home folder yesterday, so it should be trusted for good. Why is my Claude Code background session being refused there?**

Trust for the home directory is never saved by Claude Code, so yesterday's acceptance doesn't carry over. A background session whose directory is your home directory can therefore fail with this variant of the `Workspace not trusted` error:

```text
The home directory is trusted one session at a time
```

One fix is to run the command from a terminal that is in your home directory, which lets the workspace trust dialog appear. The other is to start the session from a project directory.